**Troubleshooting: HTTP 200, but no usable structured output**

*Symptom.* A Claude API request with structured outputs (a JSON schema in `output_config.format`, or tools marked `strict: true`) goes to Claude Opus 5.6 or Claude Sonnet 5.6. The call returns 200, yet `content` is empty or the JSON stops partway.

*Diagnosis.* Inspect `stop_reason`. The value `"schema_enforcement_failed"` means that the output never matched the schema. This response is billed, and in a batch it is reported as `succeeded`. The SDKs raise no API error for it and make no retry, so your code has to detect it.

*Fix.*

1. Throw the response away. Besides empty `content` or truncated JSON, it can hold tool calls, and those must not be run.
2. Send the request again, which can succeed. If the request was on a message thread, resend it as a new thread. Any server tools in the request can run again on this attempt.
3. After a second failure, compare the prompt with the schema and confirm that both ask for the same keys and the same values.

*Other forms of the same failure.* Amazon Bedrock does not return a 200 with this stop reason. There the failure is a 400, or an `error` event if you are streaming. On a message thread, a stream that has already sent part of the tool call ends with that `error` event as well. In these cases the request itself is valid, so discard the output and follow the same three steps.